**Q: I'm writing a least-privilege policy for a service that manages Managed Agents vaults on Claude Platform on AWS. What's the action name for each vault endpoint?**

The vault object has six IAM actions under the `aws-external-anthropic` prefix, one per route:

- Create: `POST /v1/vaults` needs `CreateVault`.
- List: `GET /v1/vaults` needs `ListVaults`.
- Read one: `GET /v1/vaults/{id}` needs `GetVault`.
- Modify: `POST /v1/vaults/{id}` needs `UpdateVault`.
- Archive: `POST /v1/vaults/{id}/archive` needs `ArchiveVault`.
- Delete: `DELETE /v1/vaults/{id}` needs `DeleteVault`.

Listing and fetching are distinct, so `GetVault` alone won't authorize `GET /v1/vaults`. Likewise, a service that archives vaults but never deletes them can hold `ArchiveVault` without `DeleteVault`.